Anthropic's article "Building effective human-agent teams" (June 24, 2026) describes how an Anthropic engineering leader coached his agents once they had become more independent. He taught them to treat human attention as a scarce resource. In practice that meant three things: batching questions so they could be answered in a single pass, repeating key context to get a human up to speed quickly, and limiting how many things each human sees at once.